**Duvo in the Claude marketplace**

Duvo is a plugin listed in the Claude marketplace at claude.com/marketplace/plugins/duvo-mcp. Its listing summarizes the purpose in one line: "Create, monitor, and manage your Duvo automations." The page carries an "Add to Claude" link.

The plugin connects a user's Duvo workspace to Claude. According to the listing, a user with a connected workspace can do three kinds of work: start and monitor agent runs, manage case queues, and pull up Clarity processes and Pulse dashboards. These abilities come with a set of tools, which are named operations that the plugin makes available. Two groups of tools line up with the first two kinds of work.

Agents are the first group. Among the listed tools with "Agent" in the name are `createAgent`, `createAgentFolder`, `createAgentCaseTrigger` and `consumeAgentSuggestion`. Three of the four begin with `create`, and the remaining one refers to an agent suggestion.

Cases are the second group. The plugin lists `createCases` and `assignCaseLabels`, along with three bulk operations: `bulkReprocessCases`, `bulkUpdateCasePriority` and `bulkUpdateCaseStatus`. The two update tools are named for separate properties of a case, one for priority and one for status, while the third bulk tool is named for reprocessing.

One tool name joins the two groups. `createAgentCaseTrigger` refers to both an agent and a case, so a reader looking through the Duvo plugin's tools for the word "Case" will find it next to the case tools even though its name starts like the agent tools.